An error comes back when a Claude Haiku 5.5 request tries to dictate a thinking budget in tokens. The cause is `budget_tokens`, the setting for manual extended thinking, which code carried over from Claude Haiku 4.5 may still include. Claude Haiku 5.5 makes the decisions about timing and amount of thinking itself, so the budget setting has to be removed in favor of that behavior. The Claude API's name for this replacement is adaptive thinking.